Kwame maintains a mobile shopping app and repeats the same four chores in PostHog each week: he adjusts rollouts, pulls numbers, checks tests and chases bugs. He works in Claude Code and would like a short, fixed entry point for each chore.

The PostHog plugin for Claude Code includes 12 slash commands, which are commands typed with a leading slash. Its marketplace listing describes them as being for streamlined workflows. Four of the 12 match Kwame's routine:

```
/posthog:flags
/posthog:insights
/posthog:experiments
/posthog:errors
```

The `/posthog:flags` command is for feature flag management, and `/posthog:insights` is for analytics queries. A/B testing goes through `/posthog:experiments`, while `/posthog:errors` is for debugging. Kwame gets the commands by installing the plugin with `claude plugin install posthog`, and he then authenticates via OAuth using `/mcp`.